**`/plan`**

`/plan` is a command shortcut that enables plan mode directly from the Claude Code prompt. It was added in version 2.1.0, released on January 7, 2026. That release also removed the permission prompt that had appeared when entering plan mode, so users could go into the mode without approval.

```
/plan
```